How large will a conversation be once old tool results are cleared? The Claude API can preview that number. Take the model, the messages and the context editing configuration (a beta feature that clears old content before the prompt reaches Claude) and send them to the token counting endpoint. Python developers using the Anthropic SDK reach it through `client.beta.messages.count_tokens`, shown here with `messages` holding the conversation history:

```python
preview = client.beta.messages.count_tokens(
    model="claude-opus-5-6",
    messages=messages,
    betas=["context-management-2025-06-27"],
    context_management={"edits": [{"type": "clear_tool_uses_20250919"}]},
)
print(preview.input_tokens)
```